# How to create your first Claude Tag bundle with the API

A Claude Tag bundle groups what Claude needs for its work, such as credentials and allowed domains, so that it can be attached to a Slack channel. The Claude Tag API, which is in beta and open to organizations on a Claude Enterprise plan, creates bundles programmatically.

**1. Get a key.** Ask your organization's primary owner, because nobody else can create one. The owner opens Organization settings > API (claude.ai/admin-settings/api-access) and grants the `read:claude_tag` and `write:claude_tag` scopes. Keep the list of holders short: the write scope can alter credentials and network access that people set up in claude.ai. Store the key in `ANTHROPIC_API_KEY`.

**2. Send the request.** A `display_name` is required, while `description` and `instructions` for Claude are optional. Include all four headers exactly as shown:

```bash
curl -X POST \
  "https://api.anthropic.com/v1/organizations/claude_tag/bundles" \
  -H "content-type: application/json" \
  -H "x-api-key: $ANTHROPIC_API_KEY" \
  -H "anthropic-version: 2026-10-21" \
  -H "anthropic-beta: experimental-claude-tag-2026-10-21" \
  -d '{
    "display_name": "Support tools",
    "description": "Billing and status lookups for the support team"
  }'
```

**3. Keep the `id`.** The reply describes the new bundle:

```json
{
  "type": "bundle",
  "id": "capp_011CZkZjLP1cWxj5EtMmdgbq",
  "display_name": "Support tools",
  "description": "Billing and status lookups for the support team",
  "instructions": null,
  "created_at": "2026-12-20T17:04:11Z",
  "updated_at": "2026-12-20T17:04:11Z"
}
```

Here `instructions` is `null`, since the request didn't set any. Save the `id` as `BUNDLE_ID`, because later requests for this bundle carry it in their URL.

At this point the bundle holds nothing and applies nowhere. It still needs contents, such as a credential, and it still has to be attached to a channel.